The Operations section of a Model Context Protocol (MCP) group charter documents the group's current meeting approach. SEP-2149 (created 2025-01-15, Final status) illustrates it with two meetings. A Working Session runs weekly or biweekly for 60 minutes and covers technical discussion and proposal review. Office Hours run monthly for 30 minutes and offer open Q&A for newcomers and observers. These are examples rather than a fixed cadence, and meeting requirements and communication channels are defined in the governance rules (Sections 1.6 and 1.7).